**Our admin describes tag settings with claude.ai labels like "Predefined values only," while my script sees a boolean. How do the two line up?**

For Claude Enterprise project tags (beta), the claude.ai setting and the `allow_any_value` field on a tag key describe the same thing. The tag key is the category, such as `team`, that claude.ai calls a tag.

| claude.ai setting | `allow_any_value` | Values a project can take |
|---|---|---|
| **Predefined values only** | `false` | Only those on the tag key's list |
| **Any value** | `true` | Any valid value except archived values |

**Any value** has limits despite its name: the value must be valid, and archived values are excluded. With **Predefined values only**, a new code must be added to the list before a project can take it.